Get Skill Version retrieves a single version of a skill through the beta Skills API on the Claude platform. The method is GET, and the path names both the skill, through the `{skill_id}` placeholder, and the particular version, through the `{version}` placeholder.

```
GET /v1/skills/{skill_id}/versions/{version}
```

It differs from List Skill Versions, whose path stops at `versions` and does not name a version.